**Signed headers on an upload URL for Claude**

Signed headers are the HTTP headers covered by an upload URL's signature. When a remote MCP server issues URLs for Claude under the experimental `io.modelcontextprotocol/files` extension and the signature can cover headers, it should cover `Content-Length` and a write-once condition. Both are signed as headers, not in the query. The condition must be one the storage enforces, such as `If-None-Match: *`. It goes in the target's `headers`, while `Content-Length` stays out, because Claude sets it to the file's `size` for targets without `form`.

```json
"headers": { "Content-Type": "application/pdf", "If-None-Match": "*" }
```